**My HTTP wrapper stamps `managed-agents-2026-04-01` on every Claude Managed Agents call. Can I layer the memory header on top?**

*One shared client handles sessions, agents and memory stores, so appending a value would be the smallest diff.*

No. On memory store endpoints the two beta headers are mutually exclusive. The July 2, 2026 release made `agent-memory-2026-07-22` the replacement for `managed-agents-2026-04-01` on those endpoints, and a request that carries both gets a `400` error. Give your wrapper a branch so that memory store requests send only the new value:

```
anthropic-beta: agent-memory-2026-07-22
```

The same rule covered SDK code that passes `betas` explicitly on memory store calls: the old string had to be replaced with the new one, and adding a second entry triggered the error.